The screener used in Anthropic's AI Fluency Index (February 2026) was a filter that narrowed Claude.ai conversations down to substantive exchanges with multiple back-and-forths. It excluded four kinds of content: greetings, single-word exchanges, test messages, and pure chitchat. The study then examined the conversations that passed for 11 observable behaviors taken to represent AI fluency.